The contact schema is a compact example of JSON outputs, the Claude API feature configured in `output_config.format`. It defines an object with three strings and a boolean, names all four properties in `required`, and sets `additionalProperties` to `false`.

```json
{
  "type": "object",
  "properties": {
    "name": {"type": "string"},
    "email": {"type": "string"},
    "plan_interest": {"type": "string"},
    "demo_requested": {"type": "boolean"}
  },
  "required": ["name", "email", "plan_interest", "demo_requested"],
  "additionalProperties": false
}
```

Sent to `claude-opus-5-6` with a sales email from John Smith about the Enterprise plan and a demo, it produces JSON like this:

```json
{"name": "John Smith", "email": "john@example.com", "plan_interest": "Enterprise", "demo_requested": true}
```